A first-year student named Priya has Contracts at nine tomorrow and wants practice answering out loud, one question at a time, the way she will have to in class. A list of questions with answers printed underneath would let her peek.

The `cold-call-prep` skill in the Law Student plugin of Anthropic's claude-for-legal repository handles this in its drill step, Step 3. There Claude is instructed to follow the `socratic-drill` pattern. It asks Question 1 and waits for her answer before doing anything else. If her answer is both right and well-reasoned, Claude acknowledges it and moves to Question 2. She starts a session with `/law-student:cold-call-prep` followed by the case name, the pasted case text, or a path to the reading.